Diego runs a service that summarizes city council meeting packets for local reporters. He wants a gate in his Python code that turns away packets above a certain size with a friendly message and lets the rest go to Claude Opus 5.5.

Token counting in the Claude API supplies the number for that gate. He sets a limit, counts the request's input tokens with the same model and messages, and sends only when the count isn't above the limit:

```python
MAX_INPUT_TOKENS = 200_000  # your limit

# messages is the request to summarize the packet
count = client.messages.count_tokens(model="claude-opus-5-5", messages=messages)

if count.input_tokens > MAX_INPUT_TOKENS:
    print("This file is too long. Try a shorter one.")
else:
    response = client.messages.create(
        model="claude-opus-5-5", max_tokens=4096, messages=messages
    )
```

The 200,000 figure is his own choice and must stay below the model's context window, with room for the answer. A file in the counted messages has to be base64, not a URL or file ID.